Short on time, an administrator considers skipping the request for a new directory group. One analyst needs to charge Claude Code work to either of two teams, and editing a single line of `gateway.yaml` looks faster:

```yaml
- match: {groups: [team-platform, team-data]}
  cli: {availableModels: [platform-claude-opus-4-8, data-claude-opus-4-8], enforceAvailableModels: true}
```

In Claude apps gateway on AWS, where each team's model id maps to a tagged Bedrock application inference profile, this shortcut reaches far more people than the analyst. With both team groups in one policy's `groups`, everyone in either team can bill either team's profile. To give the choice only to people who work for both teams, the administrator creates a dedicated identity provider group for the pair, such as `team-platform-and-data`, adds the analyst, and lists that group's policy above the single-team policies.